**Decision guide: distributing a Claude Desktop extension**

A desktop extension packs a local MCP (Model Context Protocol) server into a .mcpb file that installs in Claude Desktop with one click, sparing users manual JSON configuration and dependency management. Once you have built one, choose a route by audience.

*A few specific people or one team need it.* Share the .mcpb file with them directly. Privately distributed extensions do not update themselves, so whenever you release a new version, each user has to install the updated .mcpb file manually.

*Your organization is on a Team or Enterprise plan and the workflow is specific to it.* Custom extension uploads exist for workflows that the public directory doesn't offer. An Owner or Primary Owner opens Settings > Extensions in Claude Desktop, clicks "Advanced settings" to reach the Extension Developer section, clicks "Install Extension…", selects the .mcpb file, and follows the prompts to install and configure it.

*You want broad distribution.* Submit the extension to the official directory. Extensions installed from that directory update automatically by default. The route for listing one is the desktop extension submission form.

*What you built is a plugin or a remote connector.* The desktop extension submission form is the wrong place, because it is for local MCP servers for Claude Desktop. Plugins and remote connectors are submitted through the developer portal.